**What goes at the top of `Program.cs` to trace the Anthropic C# SDK?**

*Give me the builder chain and tell me what each call is for.*

Build an OpenTelemetry tracer provider, the object that collects spans and passes them to an exporter:

```csharp
using Anthropic;
using OpenTelemetry;
using OpenTelemetry.Trace;

using var tracerProvider = Sdk.CreateTracerProviderBuilder()
    .AddSource("com.anthropic.sdk.csharp*")
    .AddConsoleExporter()
    .Build();

AnthropicClient client = new();
```

`Sdk.CreateTracerProviderBuilder()` starts the chain. `.AddSource("com.anthropic.sdk.csharp*")` subscribes the provider to the Anthropic SDK's spans. `.AddConsoleExporter()` is the exporter in this example, and it prints each span to the console. `.Build()` creates the provider, which is held in a `using var tracerProvider` declaration.

Order matters: the provider must be registered before the first Claude API call that should be traced.